Project instructions, rules, skills, agents and custom commands reach a Claude Code cloud session as long as they live in the repository, because the session clones that repository when it starts. The locations that carry over this way are the repo's `CLAUDE.md` file and its `.claude/rules/`, `.claude/skills/`, `.claude/agents/` and `.claude/commands/` directories. Don't count on the full set in three cases. Skills, agents and commands may be skipped by a cloud thread in a project, and less repository configuration is loaded by PR Steward sessions and by Approvals classifier runs.